Before sending scanned invoices for extraction, a wholesale florist's back-office tool checks how large each request will be, including the JSON shape it asks for. The check uses `beta.messages.count_tokens()`. Having learned that the `anthropic` Python SDK 1.x refuses schema dictionaries, the developer swaps in the Pydantic class `Invoice`, and the call still does not work.

The beta and non-beta counters differ. `beta.messages.count_tokens()` only ever took `output_format` as a dict, and in 1.x it has no such parameter at all, so a class cannot go there. The non-beta `messages.count_tokens()` does accept a type, though it raises `TypeError` for a dict. That leaves two valid forms:

```python
# Beta: schema goes in output_config
client.beta.messages.count_tokens(..., output_config={"format": {"type": "json_schema", "schema": Invoice.model_json_schema()}})

# Non-beta: a type is accepted
client.messages.count_tokens(..., output_format=Invoice)
```